**How do I upgrade the Anthropic Go SDK for Claude API version 2026-10-21? Is it only a version bump?**

**Answer:** It takes import edits as well. Go SDK 2.0.0 is the first release that uses Claude API version `2026-10-21`, and a new major version of a Go module comes with a new import path: `github.com/anthropics/anthropic-sdk-go/v2`. Rewrite every import of the SDK, subpackages such as `option` included, so that it begins with that path:

```go
// Before
import (
	"github.com/anthropics/anthropic-sdk-go"
	"github.com/anthropics/anthropic-sdk-go/option"
)

// After
import (
	"github.com/anthropics/anthropic-sdk-go/v2"
	"github.com/anthropics/anthropic-sdk-go/v2/option"
)
```

After changing the imports, fetch the module:

```bash
go get github.com/anthropics/anthropic-sdk-go/v2
```

Release this along with your fixes for the API's breaking changes.